**`AnalyticsUser` (Claude Analytics API)**

`AnalyticsUser` is the object in the Claude API's organization Analytics group that represents a user in the organization. It has three fields. `type` is the object type and is always `"user"`. `id` is a string holding the tagged user identifier, in a form such as `user_...`. `email_address` is a string holding the user's email address.

```
AnalyticsUser object
  type: "user"
  id: string
  email_address: string
```